# Test plan: a helper that builds web search tool definitions

Our service assembles the web search tool entry for Claude Messages API requests from user settings. These cases check the helper's output against the API's rules. A valid reference output is:

```json
{
  "type": "web_search_20250305",
  "name": "web_search",
  "blocked_domains": ["untrustedsource.com"],
  "user_location": {"type": "approximate", "region": "California"}
}
```

| Case | Input | Expected behavior |
|---|---|---|
| 1 | A list of trusted sites | Emit `allowed_domains`, which includes results only from those domains, for example `["example.com", "trusteddomain.org"]`. |
| 2 | A list of unwanted sites | Emit `blocked_domains`, which keeps those domains out of the results. |
| 3 | Both lists | Refuse locally, because the API answers a request with both fields with a 400 error. |
| 4 | `https://example.com/blog` | Strip the scheme and emit `example.com/blog`. Entries are bare domains with an optional path. |
| 5 | A location with only a time zone | Accept it. One of `city`, `region`, `country` or `timezone` is enough, and `timezone` is an IANA ID such as `America/Los_Angeles`. |
| 6 | Any location | Set `type` to `approximate`, the required value. |
| 7 | A country | Emit a two-letter ISO 3166-1 alpha-2 code such as `US`. The API rejects an unsupported code with a 400 error. |

One failure lies outside the helper's control and needs a test in the calling code. Web search is enabled for an organization unless an administrator disables it in the Claude Console (platform.claude.com/settings/capabilities), the page that also lets them restrict searchable domains. In the disabled state, a request that includes the tool fails with a 400 `invalid_request_error` saying that web search is not enabled. The handler must catch this at the request level, since it does not arrive as an error code inside a search result.